# Glossary: the vocabulary of progress updates on the Claude Messages API

**Progress update.** A short note that Claude writes between tool calls, on models that support the feature, such as `claude-fable-5-2` and `claude-opus-5-6`. It tells the person watching the agent what Claude found and what it does next. A progress update is not reasoning.

**Thinking block.** The content block that carries a progress update. Each update has a thinking block of its own, placed directly ahead of the tool call that it introduces. The block has no text by default, which is why an app that draws only text blocks looks silent during tool use.

**`thinking.display`.** The Messages API setting whose `"updates"` value puts text into progress updates. That value is in beta, and each request that uses it must carry the `thinking-display-updates-2026-08-18` beta. Under `"updates"`, reasoning blocks stay empty, so an app can show every thinking block that has text.

**Status line.** The usual way to present updates: one line for each tool-call step, with no reasoning on screen.

**Summary of the thinking.** The alternative for an app that wants people to see the reasoning as well.

**Thinking titles.** The alternative for a status line that runs while Claude thinks.

**Custom tool that sends a message.** A tool that the developer gives Claude when people need exact text, such as code, partway through a task.

**Zero data retention (ZDR).** Progress updates are eligible for ZDR. Restrictions apply to Covered Models.